**Scoring a whole RAG pipeline by its answers**

To learn how often a retrieval augmented generation (RAG) system ends up giving the right answer, count the correct answers and divide by how many questions were asked. With 100 questions and 75 correct answers, for example, the result is 75%. Because each answer depends on both the retrieval step and the generation step, the figure reflects the complete pipeline. The Claude Cookbook's RAG guide calls this metric End-to-End Accuracy.